**Q: I assumed that once Anthropic approves one of our customers, that approval is what supplies zero data retention. Is that right?**

Not quite. When your end customers apply to Anthropic for zero data retention (ZDR) on Claude Platform, three things do three separate jobs. Your own Legacy ZDR arrangement is what provides ZDR. The Platform Zero Data Retention terms, which your admin accepts, extend that ZDR to the Covered Models those terms cover. Anthropic's approval decides which of your end customers can use ZDR on those models. The approval is therefore about who may use ZDR, while the ZDR itself comes from your arrangement and the terms.